**Error: `requires a git source, but no GitHub remote was detected`**

Seeing this message after running `claude -p` with `--environment` in a checkout from a non-GitHub host means the repository address didn't fit what Claude Code accepts. Only two-part paths of the form `<owner>/<name>` pass; something like `group/subgroup/name` does not. The host must be a domain name, for example `git.example.com`. An SSH alias standing for a domain name also works, starting with Claude Code v2.1.329. The address being checked is the checkout's `origin` remote, so inspect that. This applies to self-hosted environments, which run cloud sessions on your runners and are in public beta on Team and Enterprise plans.